Last week Ingrid, a technical writer, renamed a folder in the repository that holds her team's documentation plugins. The catalog still validates cleanly, but installing the plugin now stops with a complaint about a missing path.

This is expected behavior for a Claude Code plugin marketplace. An entry in `marketplace.json` can give its `source` as a relative path, such as `"./plugins/my-first-plugin"`. When that directory doesn't exist, `claude plugin validate` still passes, and `claude plugin install` fails with:

```
Source path does not exist: <path>
```

The `<path>` part is the absolute location Claude Code checked, so Ingrid can compare it with the folder's current name. She then updates `source` to match, writing it from the marketplace root, the directory that contains `.claude-plugin/`. A test install on her own machine confirms the fix, which validation cannot do for this error.